**Getting a member's permitted sites added for the organization**

An admin setting up Claude Science in Claude may want to know which sites members had permitted while they worked in the standalone app. Members can supply that information directly: each person moving their Claude Science app work can hand over the sites they had allowed, and the admin can add them at the organization level. The item to ask members for is their list of allowed websites.